The Cloudinary Asset Management MCP Server has tools beyond upload, listing, search and folder management. Its Claude marketplace page also names `transform-asset`, `get-tx-reference`, `generate-archive`, `download-asset-backup` and `get-usage-details`. These five are among the 23 tools listed for the server, which manages Cloudinary assets: images, videos and files. Transforming is one of the four uses named in the marketplace description, along with uploading, organizing and searching.